**Design note: using Covered Models while an EFS application is pending**

*Context.* An organization on Claude Platform already has Legacy zero data retention (Legacy ZDR) and has applied for Enterprise Frontier Safeguards (EFS), which is in beta. On this platform the same application covers a data retention exemption for Covered Models, the models that require data retention. Review can take several weeks.

*What the exemption will give.* Once granted, it lets the organization use supported Covered Models under the Legacy ZDR that it already holds. It never enables Legacy ZDR. It reaches only internal-use organizations without HIPAA readiness turned on, and an exemption granted through the EFS application excludes Cyber Verification Program requests.

*Constraint during review.* Unless the organization holds an exemption already, Covered Models are available to it only with data retention.

*Interim option.* An organization with Legacy ZDR can turn on 30-day retention for a workspace. In that workspace, Anthropic retains prompts and responses.

*Follow-up to schedule.* Approval doesn't reset the workspace. The 30-day setting remains on until someone changes it on the Console's Data retention page at https://platform.claude.com/data-controls/retention, so a team that wants it off afterward needs to assign that change.

*Parallel work.* If the plan is to accept the EFS terms, start on the program requirements during review, since meeting them can take a while. Keep an eye on the application's page in the Verification Portal, Anthropic's program application site. It lists the expected decision time and any item to answer or try again. The decision itself arrives by email from Anthropic.